**Q: My Java service retrieved a user profile and got `Optional.empty()` for `programs.efs`. Is that another way of saying pending?**

It isn't. `pending` is a real Enterprise Frontier Safeguards (EFS) status, meaning Anthropic hasn't decided. An empty `programs.efs` means the customer has no EFS status whatsoever, and the response is to troubleshoot with the fix for a customer with no status.

How the empty value looks depends on the SDK language:

| Language | Empty value |
| --- | --- |
| General | `null` |
| Python, Rust | `None` |
| Ruby | `nil` |
| Java | `Optional.empty()` |

Check for the empty case before you read `programs.efs.status`, and handle it apart from `pending`, `active` and `rejected`. In C# and Go the field is named `Programs.Efs`.